Reviewing a past round of tuning means asking about both intent and substance. When a Claude-powered app is hill-climbed against a fixed eval, the round's folder (`v1/`, `v2/` and so on) answers each with its own file. The reasoning, written by the analyzer and covering what was altered and the motive, is in `change.md`. The literal modification made to the codebase, as a diff, is in `change.patch`.